**Q: If I point `/claude-api cost-optimize` at a single folder, say `workers/`, will it wander through the rest of my repository too?**

No. When the request names files or directories, those are the scope of the Claude API cost-optimization pass, so naming `workers/` confines the work to that folder. The wide default applies only when nothing is named. In that case the scope is every place the project calls the Claude API, which means request builders, agent loops, and batch jobs. Name a directory if you want a focused pass, and leave the request open if you want all of the project's Claude calls examined.